**Reference sheet: tool families in the Extend plugin for Claude**

The Extend plugin's page in the Claude marketplace lists its tools alphabetically. Each name begins with a verb and continues with the thing that it acts on, so the tools can be sorted into families.

*Creation, classification and deployment.* Four tools create the plugin's processing components: `create_classifier`, `create_extractor`, `create_splitter` and `create_workflow`. Two related tools are `classify_document` and `deploy_workflow_version`.

*Evaluation.* Three tools concern evaluation sets and their items: `create_evaluation_set`, `add_evaluation_items` and `delete_evaluation_item`. The add tool is named in the plural and the delete tool in the singular.

*Webhooks.* Four tools form two matching pairs. Endpoints have `create_webhook_endpoint` and `delete_webhook_endpoint`. Subscriptions have `create_webhook_subscription` and `delete_webhook_subscription`.

*Cancelling runs.* A run is one execution of a processing job, and four tools cancel runs:

- `cancel_classify_run`
- `cancel_extract_run`
- `cancel_split_run`
- `cancel_workflow_run`

*Deleting runs and files.* Six tools delete runs, and one deletes files:

- `delete_classify_run`
- `delete_edit_run`
- `delete_extract_run`
- `delete_parse_run`
- `delete_split_run`
- `delete_workflow_run`
- `delete_file`

Classify, extract, split and workflow runs each appear in both the cancel family and the delete family. Edit runs and parse runs appear in the delete family through `delete_edit_run` and `delete_parse_run`.